By default, every URL from a given source may be fetched by `web_fetch` in the Claude Managed Agents beta API. The object for that default is `BetaManagedAgentsWebFetchURLSourceAll`:

```json
{"type": "all"}
```

To make a source contribute no fetchable URLs, the object is `BetaManagedAgentsWebFetchURLSourceNone`:

```json
{"type": "none"}
```

For URLs found in the text of user messages, the setting takes either of those objects, and that two-way choice is called `BetaManagedAgentsWebFetchURLSourceUserInput`.